A Claude Messages API stream with `display: "titles"` can mix deltas that hold a newline-terminated status line with deltas that hold nothing:

```sse
event: content_block_delta
data: {"type":"content_block_delta","index":0,"delta":{"type":"thinking_delta","thinking":"Outlining the provisioning and replication setup step.\n"}}

event: content_block_delta
data: {"type":"content_block_delta","index":0,"delta":{"type":"thinking_delta","thinking":""}}
```

A client ignores the second kind. Each delta of the first kind is one thinking title (a beta feature), delivered in a separate `thinking_delta` event, and the client shows whichever came in last.